**`anthropic.session.id` works across traces and threads**

`anthropic.session.id` is the grouping attribute that collects a whole Claude Managed Agents session from OpenTelemetry data, with all of its threads. Apply it across traces, not within one. A session's spans can be in several traces, for example when a later request is sent from a new root trace, and a session can have several threads when multiagent orchestration is on.